The "For the advisor" questions in a brief from /alts-brief, a skill in Anthropic's Claude for Financial Advisors plugin, cover the lookback window if Claude defaulted to trailing 12 months, whether the firm counts unfunded commitment toward the alts target, the cash-buffer threshold if one was assumed, and whether two unmatched positions are the same fund. They ask about holdings on a platform whose read came back `NOT CONNECTED` beside one for its step that answered, noting that an upload or paste adds them. They also ask for anything a "— pending [source]" or "not available" cell still needs.